**Q: Which tools does the Revalidata Contracts MCP server expose? Exact names, please.**

Revalidata Contracts, a contract deadline reader listed in the Claude plugin marketplace, offers eight tools through its remote MCP server. Every name starts with the prefix `prism_`:

```
prism_buy_credits
prism_get_account
prism_get_contract
prism_list_contracts
prism_review_contract
prism_send_feedback
prism_unlock_contract
prism_upcoming_deadlines
```

Four of the eight have "contract" or "contracts" in the name: `prism_get_contract`, `prism_list_contracts`, `prism_review_contract` and `prism_unlock_contract`. The remaining four are `prism_buy_credits`, `prism_get_account`, `prism_send_feedback` and `prism_upcoming_deadlines`. The prefix matches the listing's address, claude.com/marketplace/plugins/prism-mcp, and the server uses OAuth sign-in.